**Q: I'm building a native Mac app and want Zoom meetings to run inside it. Is there a Claude skill for that?**

Yes. The skill is named `zoom-meeting-sdk-macos`, and it belongs to the partner-built Zoom plugin in the GitHub repository anthropics/knowledge-work-plugins. Its file is `partner-built/zoom-plugin/skills/meeting-sdk/macos/SKILL.md`. The skill's stated purpose is building macOS apps with embedded Zoom meeting capabilities, and it is centered on the Zoom Meeting SDK for macOS native apps. The Zoom plugin as a whole is a Claude plugin for planning, building and debugging Zoom integrations, and this skill is the part that deals with the macOS Meeting SDK.